A principal engineer keeps repeating the same conventions to the coding agent, and so does everyone else in her group. Some rules hold for the entire company, while others belong to one project.

Claude Code handles both through files named `CLAUDE.md`, which hold an organization's standards and guidelines. For company-wide standards, the organization deploys `CLAUDE.md` files to system directories. For a single project, the team creates a repository-specific file that describes the project's architecture and contribution guidelines.

Claude Code references these files automatically, so developers don't have to point it to them. She would place the shared conventions in the system-directory file and the notes on her own service in that repository's file.